# Line by line: the kubectl commands that stop an old release

Before upgrading self-hosted Claude Managed Agents on Kubernetes, and once no session is running, six commands shut down the old release. Four of them select on the label `anthropic.com/role`, whose values here are `server`, `dispatcher`, and `sandbox`.

```bash
server=$(kubectl -n cma-server get deployment -l anthropic.com/role=server -o jsonpath='{.items[*].metadata.name}')
```

This stores the name of the server's Deployment in `$server`. Print it with `echo "$server"`, and if nothing appears, check which cluster `kubectl` points to.

```bash
kubectl -n cma scale deployment cma-dispatcher --replicas=0
```

The dispatcher is the component that manages sandboxes, and it stops first.

```bash
kubectl -n cma wait --for=delete pod -l anthropic.com/role=dispatcher \
  --field-selector=status.phase=Running --timeout=2m
```

This waits up to two minutes for running dispatcher pods to be deleted.

```bash
kubectl -n cma delete pod -l anthropic.com/role=sandbox
```

Now the sandbox pods end. The server is still running at this point, which is required: sandboxes that stop without it lose memory store files that they haven't saved. Run these three `-n cma` commands once for each environment, and edit only the namespace after `-n`.

```bash
kubectl -n cma-server scale deployment/$server --replicas=0
```

With every dispatcher and sandbox pod gone, the servers scale to zero.

```bash
kubectl -n cma-server wait --for=delete pod -l anthropic.com/role=server --timeout=90s
```

The final command waits up to 90 seconds for the server pods to be deleted. All of this happens inside the maintenance window, which starts when you begin stopping running work.